**We're building a web app and a React Native app from shared code. Can both call Claude directly with the TypeScript SDK?**

Not as things stand. React Native is not supported by the Anthropic TypeScript SDK at this time. Web browsers do appear among its runtimes, but browser use is disabled by default so that your API credentials aren't exposed. The supported server and edge runtimes include Node.js 20 LTS or later (non-EOL versions), Deno v1.28.0 or higher, Bun 1.0 or later, Cloudflare Workers and Vercel Edge Runtime, and any of these can host the Claude calls for both apps. To ask for another runtime environment, open an issue, or upvote an existing one, on the `anthropics/anthropic-sdk-typescript` repository on GitHub.